Sprint planning for a warehouse robot-scheduling assistant includes a story to provision a storage bucket, because the team believes that zero retention on Claude Opus 5.6 is impossible without one. The assistant calls that model through Amazon Bedrock.

The story may be unnecessary. Enterprise Frontier Safeguards (EFS), Anthropic's beta Zero Data Retention (ZDR) offering, normally requires a customer-owned bucket for Sealed Safety Data, which consists of encrypted prompts, responses, and model reasoning. Amazon Bedrock differs for Claude Opus 5.6. There, EFS might not write this model's data to the customer's bucket, and eligible customers can qualify for ZDR on Claude Opus 5.6 with no bucket at all.

The team should first find out whether it qualifies, since Claude Opus 5.6 otherwise requires 30-day data retention. Access to EFS on Amazon Bedrock comes through AWS.